**Q: I'm helping a teammate debug a Zoom token failure. App type, scopes and expiry all look fine at a glance, but we run dev, stage and prod. What should I ask them for?**

A: A token mixup is worth ruling out. The Token + Scope Playbook in the partner-built Zoom plugin (Anthropic's knowledge-work-plugins repository) warns that mixups happen when tokens are created from multiple environments (dev/stage/prod) or accounts. Its fifth and last step is to confirm which account and app the token belongs to, and it says to ask for three things:

- the app type, meaning Server-to-Server OAuth or User OAuth
- the account id, in human-readable form
- the exact endpoint being called

With three environments producing tokens, your setup fits the condition the playbook describes.